**Worked example: three questions about one contract with the Claude Files API**

A developer wants `claude-opus-5-6` to answer several separate questions about `contract.pdf`. Sending the PDF again for every question is unnecessary, because the Files API returns a `file_id` that any number of Messages API calls can reuse. The Python code below needs Anthropic SDK 0.124.0 or later and sends no beta header. The Files API is not offered on Amazon Bedrock or Google Vertex AI.

```python
import anthropic

client = anthropic.Anthropic()

# 1. Upload once
uploaded = client.files.upload(
    file=("contract.pdf", open("contract.pdf", "rb"), "application/pdf"),
)

# 2. Ask each question with the same file_id
questions = [
    "What are the key terms and conditions?",
    "What is the termination clause?",
    "Summarize the payment schedule.",
]

for question in questions:
    response = client.messages.create(
        model="claude-opus-5-6",
        max_tokens=16000,
        messages=[{
            "role": "user",
            "content": [
                {"type": "text", "text": question},
                {
                    "type": "document",
                    "source": {"type": "file", "file_id": uploaded.id}
                }
            ]
        }],
    )
    text = next((b.text for b in response.content if b.type == "text"), "")
    print(f"\nQ: {question}")
    print(f"A: {text[:200]}")

# 3. Clean up
client.files.delete(uploaded.id)
```

Step 1 runs outside the loop, so there is one upload for three requests. The tuple holds the filename, the content and the content type.

In step 2, each request combines a text block carrying the question with a `document` block carrying the reference. The answer is picked out by block type: the generator selects text blocks, `next` takes the first, and an empty string stands in when none exists. Although the upload itself is free, the contract's content is billed as input tokens when it is used in messages.

Step 3 passes the ID string to `client.files.delete`. Without that call the contract would stay stored, since this upload set no expiry and files persist until they are deleted or expire.